A parking-garage operator is porting its agent monitor from Python to Go, with a Java version planned. The line that spots instructions still in the queue compared a timestamp to `None`, and the team needs the equivalent in each language.

The field is the `processed_at` timestamp on events in a Claude Managed Agents (beta) session's history, set when an event finishes processing. Java and PHP name it `processedAt`, while C# and Go name it `ProcessedAt`.

While an event you sent is queued behind earlier events, the field is unset. That value is `null`, with these language-specific forms:

- Python and Rust: `None`
- Ruby: `nil`
- Java: `Optional.empty()`
- Go: `time.Time{}`

The Go monitor checks `ProcessedAt` for `time.Time{}`, and the Java one checks `processedAt` for `Optional.empty()`. Note that `user.define_outcome`, `user.custom_tool_result`, and `user.tool_result` arrive already stamped.